**"Compare against" in Remote Control sessions**

"Compare against" is an option in the Changes pane of a Remote Control session at claude.ai/code. It compares the session's pushed commits with another GitHub branch. Claude Code 2.1.341 (December 9, 2026) added it, and the same release changed how the location of a new Remote Control session is chosen at claude.ai/code: a computer is picked first, and then one of its folders.